Name, role, location and start date are details that change from one new hire to the next, so a reusable onboarding request in Claude should ask for them up front. A Senior Data Engineer starting in London on Monday 21 September, for instance, supplies the role, place and date, and the person's name completes the set. Gathering these four items is the first step of `/first-week-plan`, the sample skill (saved instructions for a single task) in Claude Academy's tutorial for HR teams.